"It quits the moment it starts," says Priya, a data journalist trying to reach Claude Code from her phone by text. The error reads `authorization denied`, and she remembers clicking Don't Allow on a macOS dialog earlier.

That click is the cause. Claude Code's iMessage channel, a macOS-only plugin in research preview that pushes texts into an open session, reads the protected Messages database at `~/Library/Messages/chat.db`. Its server exits immediately with `authorization denied` when it lacks access. If the macOS prompt was denied or never appeared, access has to be granted by hand.

Priya opens **System Settings > Privacy & Security > Full Disk Access** and adds her terminal. With Claude Code started as `claude --channels plugin:imessage@claude-plugins-official`, she starts the plugin's MCP server with Full Disk Access by reconnecting it at the prompt:

```
/mcp reconnect plugin:imessage:imessage
```

The line `Reconnected to plugin:imessage:imessage` shows that it started.